The lead of an esports tournament platform wants a person to sign off before its live moderator agents change, and wants deploys to come from main alone. The GitHub Actions job that runs `ant apply` (CLI 1.30.0 or later) gets both from a GitHub environment, protected with required reviewers and restricted to main:

```yaml
jobs:
  apply:
    environment: agents-prod
    permissions:
      id-token: write
      contents: write
```

`contents: write` lets the job push `claude-lock.json`, the lockfile of resource IDs.

Naming an environment also affects Workload Identity Federation, the sign-in that uses GitHub's identity token in place of a stored API key. The token's `sub` claim becomes `repo:<owner>/<repo>:environment:agents-prod`. The federation rule's `subject_prefix` must match that value, with the platform's own owner and repository filled in.